component-patterns.md is one of the reference files in plugin-dev's plugin-structure skill for Claude Code, and it deals with advanced organization patterns. It explains the component lifecycle, made up of discovery and activation, and presents organization patterns for commands, agents, skills, hooks and scripts. Cross-component patterns and best practices for scalability are also part of the file.